A marina's berth-allocation assistant works entirely from files that the harbour office supplies. Its developer wants the standard agent tools available, with nothing reaching out to search or fetch web pages. In Claude Managed Agents, one entry in the agent's `tools` array does this in the TypeScript SDK:

```typescript
{
  type: "agent_toolset_20260401",
  default_config: { enabled: true, permission_policy: { type: "auto" } },
  configs: [
    { name: "web_fetch", enabled: false },
    { name: "web_search", enabled: false },
  ],
}
```

`default_config` enables the toolset and sets its permission policy, while `configs` names `web_fetch` and `web_search` and switches each off. The entry is passed to `client.beta.agents.create`.

The `auto` policy means that a tool call can pause for approval, which the application's event-stream loop answers. If the marina runs allocations with nobody watching, the answer should be `deny`. Never answer `allow` to every paused call.